Losing the ability to call Claude is the cost of narrowing an `ant` CLI login to the organization-administration scope. OAuth scopes define what a Claude API token may do, and a login that requests only `org:admin` leaves out all the scopes it would have asked for otherwise. This replacement is what happens with `ant auth login --scope "org:admin"`: the `--scope` value takes the place of the requested set rather than extending it.